Anthropic's "A guide to the anatomy of effective commerce agents" (September 2, 2026) says a commerce agent should be inside the organization's release calendar. The agent is one deployment unit, so a bad change reaches every user at once. The guide gives three practices: roll prompt and skill changes to a canary cohort first, keep a switch that turns off one skill without a deploy, and freeze the agent ahead of peak periods the same way other systems are frozen.